**How to create a Claude API telemetry destination with the Python SDK and confirm delivery**

A destination is the record that tells the Claude API where to send OpenTelemetry spans for Messages API requests and Managed Agents sessions. These steps create one from code, using admin credentials, and then check it.

1. Call the telemetry destinations API with your observability platform's endpoint URL and headers:

```python
import anthropic

client = anthropic.Anthropic()

destination = client.organization.telemetry_destinations.create(
    endpoint_url="https://gateway.example.com/otlp",
    headers={"authorization": "Bearer YOUR_OBSERVABILITY_API_KEY"},
    traces={"content_mode": "metadata_only"},
    workspaces={"type": "all"},
)

print(destination.id)
```

The printed `id` identifies the new destination. The same API has other methods for listing, testing, changing and deleting destinations, and for adding or removing a single workspace.

2. When you build the request, set `traces.max_content_bytes` to a number of bytes that your observability platform accepts. If you port the code, the spelling changes: C# and Go use `Traces.MaxContentBytes`, while Java and PHP use `traces.maxContentBytes`.

3. Produce some traffic in a workspace that the destination covers. Send a Messages API request from playground in the Console or from your application, or start a Managed Agents session.

4. Open the OpenTelemetry settings page in the Console and look at the destination's **Delivery** column. It should read **Healthy**, which can take about a minute. When it reads **Failing**, hover over it to read the last error.

5. Search your observability platform with the filter `service.name` = `claude-platform` to find the spans of your request.